**Migration note: moving a summarizer from single requests to batches**

A document summarizer on Claude Platform on AWS has so far sent one request at a time, and the team now wants to submit work in message batches. Access on this platform is controlled by AWS IAM, where every API route maps to an action in the `aws-external-anthropic` namespace, so the change touches the role's policy as well as the code.

Before the migration, the role holds these actions:

```text
aws-external-anthropic:CreateInference   POST /v1/messages
aws-external-anthropic:CountTokens       POST /v1/messages/count_tokens
aws-external-anthropic:CreateFile        POST /v1/files
aws-external-anthropic:ListFiles         GET /v1/files
aws-external-anthropic:DeleteFile        DELETE /v1/files/{id}
aws-external-anthropic:ListModels        GET /v1/models
```

None of them authorizes a batch. `CreateInference` covers the synchronous route only, and `POST /v1/messages/batches` maps to `CreateBatchInference`. Token counting stays under `CountTokens`. The file and model actions carry over unchanged, and `GetModel` joins them only if the service starts calling `GET /v1/models/{id}`.

The batch lifecycle adds four more actions. `ListBatchInferences` authorizes `GET /v1/messages/batches`. `CancelBatchInference` authorizes stopping a batch with `POST /v1/messages/batches/{id}/cancel`, and `DeleteBatchInference` authorizes removing it with `DELETE /v1/messages/batches/{id}`. Reading a batch takes `GetBatchInference`.

That last action is broader than a status check. It covers `GET /v1/messages/batches/{id}/results` too, so whoever can read a batch's metadata can download its output. `GetFile` behaves the same way for `GET /v1/files/{id}/content`, and `GetSkill` does for `GET /v1/skills/{id}/versions/{version}/content`. A read-only monitoring role added during the migration would be able to fetch the summaries and the bytes of uploaded files, not merely list them.